A product manager whose thinking runs in spreadsheets and data tables can now communicate an idea by building a visual prototype, and an engineer can mock up an interface quickly with no time spent on CSS. Both observations come from Alex Mullans, a product manager at Figma, who made them about working with Claude. They appear in the customer case study that Anthropic published on Figma, the design platform whose prompt-to-prototype product, Figma Make, is powered by Claude.